**Delivering skills to users without losing them**

A skill folder that an administrator drops in among a user's skills won't last in Claude Desktop on third-party (3P). The app tracks which skills each user has created or uploaded, and it removes any skill folder absent from that list. Skills meant for distribution across an organization need a different container, one that can bundle them: a plugin.